**Q: The chart in the Claude cost cookbook has a blue staircase and a shaded "dominated" area. What am I looking at?**

That chart, in the Claude Cookbook notebook "Cost Optimization on the Claude API" (August 9, 2026), plots each agent configuration by cost per 10,000 claims, on a log axis, against its mean pass count across trials. The blue staircase is the Pareto frontier: the best mean pass rate available at or below a given cost.

A configuration in the shaded, dominated region costs more than some frontier configuration without scoring higher. In the saved run, cached Opus at low effort passed 10/10 at about $1,205 per 10,000 tasks. It is dominated, because cached Sonnet at medium effort passed 10/10 at about $500.